Similar platform names can hide a difference in coverage. Claude Platform on AWS is listed with SDK tool execution for both the Messages API and Managed Agents, while Amazon Bedrock and Amazon Bedrock (bedrock-runtime) are listed with the Messages API alone. Microsoft Foundry and both forms of Claude Models on Google Cloud, Anthropic managed and Google managed, match the Bedrock pattern. On all of these Messages-only platforms, the helper that runs Claude's tool calls is available in beta for every model, under the name tool runner. The only other platform with a Managed Agents listing is the Claude API.